A data analyst comparing plugin rows with Claude Code's own analytics rows notices that most columns match while a few are always blank.

Rows from Claude Code's `telemetry` mod carry what the CLI's rows carry, gathered through `$` once a session. That covers an event id, the install's device id, the signed-in account's ids, and the session's id, model, client type, entrypoint and interactivity. An `env` block adds platform, architecture, package managers and runtimes from `$.session.machine()`, terminal, shell, CI, version control, the engine's version from `$.session.version()`, and more. The repository's remote hash sits beside the row's properties.

The blank columns hold what the engine alone knows: its runtime's version, the process's memory, the request's betas, the subscription tier and the calling agent. None of these is on `$`, so the mod leaves them empty.